**Planning an agent that reads uploaded reports and writes summaries back. Where can it run?**

*Hello! We haven't committed to a platform yet, and I want Managed Agents to handle the loop. What's on the shortlist, and does it dictate the model?*

Your shortlist has three names: the Claude API, Claude Platform on AWS, and Claude Models on Google Cloud (Anthropic managed). On each of them, the Files API is Available for Managed Agents with any model, so the platform choice doesn't narrow your model choice. Microsoft Foundry (hosted on Anthropic) is not listed for Files API use with Managed Agents; its only entry is the Messages API.

On the three listed platforms, your reports mount read-only under `/mnt/session/uploads`, and summaries written to `/mnt/session/outputs/` can be downloaded with the Files API.